In March a product designer had Claude build customer personas from his first round of interviews. Six weeks later he has eight new transcripts and worries he will have to start over and re-upload everything. Work that develops over time like this suits Projects in Claude, which are persistent workspaces that keep context across their conversations. If he uploads the initial customer research to a Project, he can add the new interviews weeks afterward and Claude still has access to the original data. The personas evolve with that earlier context rather than starting fresh in each conversation, so the new interviews build on the March findings.